Covering an entire Claude Enterprise organization in a spend review takes two habits: pass an explicit `limit` on each list call, and keep reading until no pages remain. A job that stops after the first page can miss members. Both habits apply whether the job is reading caps from the Spend Limits API or reading cost rows from the Usage and Cost Analytics API, because each of these APIs splits its results into pages linked by an opaque cursor.